**The Cashfree Connector for Claude**

Cashfree appears on the Claude marketplace at claude.com/marketplace/plugins/cashfree under the tagline "Your All in One AI Assistant." It is a connector, meaning that it links Claude with Cashfree, and its stated purpose is to let users manage their entire payments ecosystem through natural conversation.

The listing describes the connector's reach in terms of merchant dashboard data. According to that description, a user can access payments, orders, refunds, settlements, payouts, payment links, reconciliation reports, transaction activity and workflows from Claude, without jumping between tools or dashboards.

Two kinds of use are named in the listing. The connector is described as built for operational visibility and also for developer workflows. The listing adds that the connector is evolving beyond dashboard actions to support the full suite of Cashfree, Payouts, SecureID, PPI and Partners APIs used in real-world integrations. That wording presents the wider API support as a development in progress rather than as a finished feature.

Four example tasks show what the listing expects Claude to handle once it is connected: tracking live payment flows, debugging transactions, managing settlements and analyzing business performance. The listing sums up this role by saying that Claude becomes a "unified AI-powered Cashfree assistant for every payments-related task."